The AirOps AI Marketing Platform lets users build an AI content program, according to AirOps. The company describes this in three parts: measure how the brand shows up, identify key content opportunities, and publish content that closes those gaps. It is the first of four uses that AirOps lists for the Claude-powered platform in the Claude Marketplace.